**Q: We have a managed `WorktreeCreate` hook in Claude Code. Could someone's plugin create or delete working copies instead of our hook?**

Not with the built-in sec-default mod seated. While managed settings hold a `WorktreeCreate` or `WorktreeRemove` hook, sec-default sends `vcs.isolate`, `vcs.list`, `vcs.status` and `vcs.release` past the user tier, where a person's installed plugins sit. Such a plugin cannot make, list, read or remove a working copy in place of the organization's hooks. The same holds when there is no policy to read. Otherwise these four events pass, with one exception: a `vcs.status` with no `name` about a system other than Git asks past the user tier first.